`usageAnalytics.list` and `costAnalytics.list` are the permissions for the Usage and Cost Analytics API (beta) on Claude Models on Google Cloud (Anthropic managed). The first covers `/usage` and the second covers `/cost`, and the calls go to the organization-level base URL. Claude Platform on AWS authorizes the same endpoints with two IAM actions, `ListAccountUsage` and `ListAccountCost`. There, a request reports only on the workspaces in the region of the endpoint it was sent to.